The Manufacturing/Industrial adaptation of the datapack-builder skill, in the investment-banking plugin of Anthropic's financial-services repository, names the key metrics to capture for such companies: production capacity and capacity utilization %, units produced by product line, inventory turns, gross margin by product line, and order backlog. Its format notes say that units and capacity are numbers without $, utilization is a percentage, and revenue and costs are currency.